# Worked example: adjusting Claude app settings as a conversation gets harder

Priya opens a chat in the Claude app to draft a project description. General writing like this, along with simple questions and basic information requests, needs no extra effort or thinking, so she leaves the defaults in place.

Later she asks for help with a complex coding task that will run over many steps. Multi-step technical problems are among the tasks that benefit most from higher effort (more thorough responses), thinking (reasoning before the reply), or both, as are proofs and calculations, competition-level coding, comprehensive project planning and detailed document analysis.

She doesn't need a new chat. The menu next to the send button controls model, effort and thinking, and all three can change mid-conversation, applying from Claude's next response. She clicks the model name shown there and selects Claude Opus 5, knowing that "More models" lists additional options.

For effort she tries Extra high (xhigh) first, the suggested starting point for complex coding and agentic tasks on Opus 4.7 or newer. This level, available on those models, is built for long-running work of that kind and reasons more deeply than High without the full token cost of Max. She also states the problem precisely, since clear prompts help Claude use its effort and thinking time well.

Thinking is always on for Opus 5 in the app, so a "Thinking" indicator with a timer shows the processing time. When the answer arrives, she expands the "Thinking" section above it and reads the summarized approach to verify the conclusion.

For the most difficult step, where correctness is critical, she moves to Max and accepts a longer wait.